This example prompt asks Claude Cowork to write a PRD (product requirements document):

```
Write a PRD for the saved-views problem. Interview me first about the problem, who hits it, the constraints, and how we'd measure success. Then draft it in prd-template.docx, call out the goals and non-goals, match the depth of PRD-bulk-export.docx, and flag every open question for design review.
```

It runs against a working folder that contains prd-template.docx, the organization's template, and PRD-bulk-export.docx, a recent PRD the user trusts. It works without the Product Management plugin.